**Blocking an outside tool by its address**

An IT administrator, Ngozi, blocks a retired ticketing tool by listing its web address, and she wants to know whether that also covers the tool when it reaches Claude Code as a connector.

The setting is `deniedMcpServers`, the list of MCP (Model Context Protocol) servers that Claude Code blocks. Claude Code 2.1.318 (November 4, 2026) widened what a URL entry in that list matches. Since that release, a URL entry also blocks:

- Anthropic-provided servers whose upstream URL matches the entry
- connectors in cloud sessions and on self-hosted runners, where the session is given the connector's own URL

The connector match has that condition attached. Otherwise, a URL entry isn't the way to stop a connector, and it must be denied by name. If Ngozi can't count on sessions receiving the connector's own URL, she should deny the connector by name in addition to the URL entry.